A `pricing.overrides` row in a Claude apps gateway's `gateway.yaml` replaces list price for one model on one upstream, where an upstream is a configured destination for inference. The row's `upstream` field takes an `upstreams[].name` value, such as `bedrock-eu`. Per-region rates follow from that scope: give each region its own named upstream, then write one row per upstream.